# Checklist: replacing a signing secret after adopting a customer-managed key

Use this list before you rotate the signing secret of an organization webhook endpoint (Claude API, beta, `anthropic-beta: webhooks-2026-10-07`) when your default workspace uses a customer-managed encryption key. The signing secret is the value your receiver uses to verify deliveries.

1. **Find out when the endpoint was created.** If it predates the moment your key took effect, each of its values remains under Anthropic's key until a request encrypts that value.

2. **Know what the rotation changes.** Calling `POST /v1/organizations/webhooks/{webhook_endpoint_id}/regenerate_signing_secret` encrypts the secret with your key. From then on the endpoint depends on the key, even if that is its only value under it.

3. **Accept the dependency for this endpoint.** Whenever Anthropic can't use the key, deliveries of every event type to it fail, along with get and delete requests for it. Requests usually return a `500`.

4. **Accept the effect on listing.** Once any endpoint depends on the key, list requests fail completely while the key is unusable.

5. **Confirm that the key works before you start.** During a key outage, create, update, and replace-secret requests usually fail for all endpoints, dependent or not, so the rotation itself would usually fail.

6. **Have the receiver ready.** The old secret stops working immediately, and retries of earlier events are signed with the new one.

7. **Decide whether to complete the move.** Rotation covers the secret alone. Moving an older endpoint's values under your key also takes an update request, which encrypts `name` and `description`.